An ML engineer has a small test that checks which specialist a dispatcher picks, and he is tempted to use it to judge a redesign that removes the dispatcher. The support-desk example plan in anthropics/single-agent-loop-kit, from an audit dated 2026-10-08, advises against this for its own equivalent, `evals/routing_accuracy.jsonl`. That file has 8 inputs, checks only which subagent is picked first, and has no runner.

The plan says to leave it as is while the router exists but not to use it to compare designs. Its reason is that the file stops meaning anything once there is nothing to route to. The main metric agreed for the run was golden task completion instead, which grades backend actions and reply text, not the route.